**Questions from administrators about Claude Code self-hosted environments**

These answers cover Claude Code self-hosted environments, which are in public beta on Team and Enterprise plans and run cloud sessions on runners in your network.

*Can we limit one environment to a single team?*
No per-environment access control exists for dispatch. Any member of your Anthropic organization can dispatch to any environment in it, so put on a runner host only what all of those people may read.

*Could someone without a Claude account start a session on our runners?*
Yes, if an Owner routes Claude Tag channels to the environment. The Claude Tag access setting decides who is admitted, and its default covers anyone in the connected Slack workspace, with or without a Claude account.

*How do we make our own environments the only choice in the picker?*
An Owner opens the **Cloud environments** page (claude.ai/admin-settings/cloud-environments) and hides Anthropic-hosted environments. The change applies to the whole organization.

*A session looks compromised. Should we kill its runner first?*
No. Go to the **Activity** tab and choose **Revoke token** from that session's menu before stopping the runner or revoking the environment secret. Once that is done, the session can't be resumed by any runner.

*Who replaces the environment secret, and will it disrupt work?*
An Owner does it on the environment's **Configuration** tab, creating a new secret and revoking the old one, after which you roll out the new one. Expect disruption: Anthropic refuses all orchestrators and runners on the old secret, including on-demand runners from its work orders, and the runners exit, interrupting their sessions.